**Configuration review: blocking one Jira tool for a contractor group on Claude Enterprise**

**Proposed change.** An administrator wants contractors, whose role is "Custom," to lose one tool on the organization's Jira connector. The organization-wide tool policy for that tool stays at "Always allow." The custom role assigned to the contractor group sets the tool to "Blocked" on the Connectors tab.

**Comment 1: check the contractors' other roles.** The effective ceiling becomes "Blocked" when the *highest* grant across a member's custom roles is "Blocked." A contractor who also belongs to a group whose role permits the tool keeps it. Setting the organization-wide policy to "Blocked" would gray the tool out regardless of any role grant, but that policy isn't limited to contractors.

**Comment 2: tell contractors what to expect.** Because only a tool is blocked, Jira remains visible. The tool is grayed out in connector settings with the text "This tool is not enabled for your role. Contact your administrator." Blocking the entire connector for the role would instead remove Jira from their connector menu.

**Comment 3: don't test with the mobile settings screen.** The test plan treats an active-looking tool in the iOS app as a failure. In Claude Mobile on iOS and Android, a blocked tool may keep looking active in connector settings until interface updates ship. The block still holds: Claude doesn't see the tool, and calls to it are rejected.

**Comment 4: Claude Code is covered.** The proposal asks whether contractors could reach the tool from Claude Code. Connector permissions are enforced there as well, where the blocked tool is rejected and shown as disabled.